**`InputRequiredResult` for missing input (MCP SEP-2322)**

`InputRequiredResult` is the result a Model Context Protocol server returns to request more input from a client. SEP-2322 (Multi Round-Trip Requests, Final, created 2026-02-03) also uses it for incomplete answers. If the client fails to send everything asked for in earlier `inputRequests`, and the missing information is necessary to process the request, the server SHOULD respond with a new `InputRequiredResult` that asks again. The current specification takes precedence over the SEP, which is a historical record.